**Q: Scheduled deployments in Claude Managed Agents: what are they good for?**

They are meant for recurring work. When Anthropic introduced scheduled deployments in public beta on June 9, 2026, it suggested three examples: a nightly data sync, a weekly compliance scan, and a daily digest. All three are tasks that repeat at a regular interval, which matches how the feature operates. A scheduled deployment runs a Claude Managed Agents agent on a cron schedule, and every time the schedule fires, the agent opens a new session and completes its task. For the daily digest, the agent would start a new session each day, and you would have no scheduler to build or host.